Skills on the Claude API (beta) are packages of instructions, code and resources, and their token cost depends on how much of a skill is loaded. The Claude Cookbook tutorial of October 14, 2025 compares three cases. A skill's metadata alone, meaning its name and description, costs minimal tokens. A fully loaded skill costs about 5,000 tokens, paid when the skill is used. Manual instructions written into the prompt cost 5,000-10,000 tokens per request and give variable quality, while both Skills cases are rated expert-level.